Jonah stammers and dreads speaking up in meetings. He wants somewhere to try a conversation many times without an audience, but the tools he finds seem aimed at salespeople.

Yoodli, an AI roleplay platform built on Claude, has found traction beyond enterprise sales with individuals practicing everyday communication, according to Anthropic's case study. CTO Derek Sessions said: "We've had users recovering from strokes, users with workplace anxiety, and users who struggle with stammers all reach out to share how Yoodli has helped them achieve their goals." These are users' own reports, relayed by Sessions. He added that for them, "the fact that it's a private, safe space with endless practice has been key."

Professionals in healthcare and education settings also use the roleplays, preparing for emotionally complex conversations where clarity and empathy are critical.